**Decision guide: is AI Fluency for Scientists the right course for you?**

AI Fluency for Scientists is a beta course on Claude Academy. It is a structured program that teaches scientists to approach their work in an AI-fluent way. Four questions settle whether it fits.

**Do you work in the life sciences?** The course is written for working scientists in that field, and it covers bench, computational and clinical roles alike. Someone who has never used an AI tool can start it, because no AI experience is needed.

**How much time do you have?** The whole program is 40 lessons and runs about 3 hours. A single lesson takes between 2 and 7 minutes, so you can fit one into a short gap in the day.

**Do you prefer doing to reading?** Most lessons are hands-on exercises carried out in Claude, so expect to spend much of the time working in Claude yourself.

**What do you want to leave with?** If you need a completion badge, this course does not award one. What it gives you is three things that you build along the way:

1. A workspace where Claude already knows your research, so that you stop explaining it.
2. An agent that finds the new papers in your field and reports to you every week.
3. A five-task benchmark that shows whether a new model is better at your work.

A clinical researcher who is new to AI, has about three hours available and wants a weekly report on new papers matches the course well. A learner whose main goal is a badge does not.